A boatbuilder's developer notices that the Security posture page for their Claude Enterprise organization counts more controls than his script does, and considers padding the gap with passes so the totals agree.

Padding would be wrong. The Compliance API's Security posture response leaves out some controls that the page counts, and it does not name them, so both the passed number and the total can be lower than the page's. An omitted control must never be counted as Passed.

Partial detection is possible by keeping the organization's earlier responses and comparing `id` values, shown here in Python:

```python
earlier_ids = {c["id"] for c in earlier["controls"]}
current_ids = {c["id"] for c in current["controls"]}
dropped = earlier_ids - current_ids
```

This finds a control that an earlier response listed and the current one omits. It cannot find a control that no response has ever listed.